**I've been using the Models Overview page to check which Claude Platform features exist. Wrong page?**

For that question, a different page fits. Models Overview deals with the Claude models themselves: current model IDs, context windows, pricing and comparative latency. The list of Claude Platform features is on the Features Overview page at `https://platform.claude.com/docs/en/build-with-claude/overview.md`. It gives two things for each feature: what the feature is for and where it is available. Go there when you have a need and want to find the feature that matches it, or when you already know the feature and want to check its availability. The two URLs both end in `overview.md`, which makes them easy to confuse, so look for `build-with-claude` in the path.